To have `claude-opus-5-6` call a weather function with a string `location` and a `unit` of only `celsius` or `fahrenheit`, describe those rules in the tool's `input_schema` and mark the tool `"strict": True`. The Python SDK code below does that through the Claude API. The feature in use is strict tool use, which makes tool inputs follow the JSON Schema.

```python
weather_tool = {
    "name": "get_weather",
    "description": "Get the current weather in a given location",
    "strict": True,
    "input_schema": {
        "type": "object",
        "properties": {
            "location": {"type": "string"},
            "unit": {"type": "string", "enum": ["celsius", "fahrenheit"]},
        },
        "required": ["location"],
        "additionalProperties": False,
    },
}

client = anthropic.Anthropic()
response = client.messages.create(
    model="claude-opus-5-6",
    max_tokens=1024,
    messages=[{"role": "user", "content": "What's the weather like in San Francisco?"}],
    tools=[weather_tool],
)
```